A temperature of 22.5, "Partly cloudy" conditions and a humidity of 65 appear twice in the Model Context Protocol (MCP) 2026-07-28 example of a structured tool result. The first copy is JSON serialized into the `text` of a text block, with its quotes escaped, inside the `content` array. The second copy is a plain JSON object, and the `CallToolResult` for `tools/call` keeps it under `structuredContent`.

```json
{"resultType": "complete", "content": [{"type": "text", "text": "{\"temperature\": 22.5, \"conditions\": \"Partly cloudy\", \"humidity\": 65}"}], "structuredContent": {"temperature": 22.5, "conditions": "Partly cloudy", "humidity": 65}}
```